One row labeled "aws" sits in the settings file of a drone-survey reporting tool, holding a single model name. A second customer also runs on Amazon's cloud but reaches Claude through a different service, and the developer plans to reuse the row.

That row has to become two. Claude Fable 5.2 is offered through two AWS routes, and each has its own model ID, the string that names the model on a platform. Amazon Bedrock (bedrock-runtime) uses a prefixed form. Claude Platform on AWS uses the short form, the same one as the Claude API.

The tool's own lookup table, in Python:

```python
FABLE_5_2_IDS = {
    "Amazon Bedrock (bedrock-runtime)": "global.anthropic.claude-fable-5-2",
    "Claude Platform on AWS": "claude-fable-5-2",
}
```

Keying the table by service, not by cloud vendor, gives each customer the correct ID.